# What Claude's GitHub integration does

The GitHub integration in the Claude apps brings source code from GitHub into Claude, so that answers to development questions rest on the actual code. All plans include it, Free among them. On Team and Enterprise plans, a person can connect a GitHub account only while GitHub is turned on for the organization. Public repositories work with the integration, and so do private repositories once the user has granted Claude access to them.

## Two destinations for repository content

Repository content can go to either of two places. The first is a single conversation, which receives a repository. The second is a project, a workspace in Claude where a set of chats share the same background documents. A project receives the files and folders that the user selects from a repository, and it must be a private project, meaning one that hasn't been shared with other people.

## What Claude can see

The integration gives Claude the names of files and what those files contain. Four kinds of GitHub information stay out of view:

- commit history
- pull requests
- issues
- repository metadata

This boundary determines which questions the integration can support. A developer who asks how a module validates its input is asking about file contents, which Claude reads. A developer who asks who last changed that module, or what reviewers said when the change was proposed, is asking about commits and pull requests, which the integration doesn't retrieve.